**Decision Guide: Which Intuit Plugin for Claude Fits Your Situation**

Anthropic launched two plugins with Intuit on December 8, 2026: QuickBooks in Claude and Intuit Accountant Suite. The situations below show which one applies.

**You keep the books for clients.** Choose Intuit Accountant Suite, which launched in beta in the U.S. It lets accountants manage every client's books in one place under the firm's own standards of practice. Claude can help with routine work like categorizing transactions and reconciling statements, and the accountant approves changes before they are saved.

**You own a business and have never used QuickBooks.** QuickBooks in Claude can guide you through account creation in minutes. It then helps connect bank accounts and cards and bring in sales from systems like Shopify, PayPal, Stripe, and Square.

**Your books are a few months behind.** Ask Claude to use QuickBooks in Claude to go through your bank feed and categorize the backlog. It can also match transactions to invoices and bills and reconcile your accounts against bank statements.

**You want answers about cash or performance.** QuickBooks in Claude lets you ask who is late on an invoice and have a reminder email drafted. You can check whether cash covers payroll and bills, or request profit and loss or cash flow and follow up with a question such as "Why did my expenses go up this month?"

**Conditions for QuickBooks in Claude.** It is available in the U.S. on all Claude plans, although some features depend on your QuickBooks plan. Install it from the Claude Marketplace, then connect your QuickBooks account or create one.